**Option design rules in anthropic-sdk-rust**

CLAUDE.md, the contributor guide of Anthropic's anthropic-sdk-rust repository, has six rules on options. There is one way to do each thing. An option name can't change after release, so it is reviewed before the helper (hand-written public code on the generated client) ships. If two settings can contradict each other, look for one setting with more values. An on/off option accepts both values, letting a caller turn a client-level setting off for one request. The environment never overrides a value set on purpose unless the caller asks. The doc comment of an option with a default states that default.